To stop Claude from dropping an optional value in schema-constrained output, a developer using Claude Mythos Preview or a model numbered 5.5 or lower, such as Claude Haiku 5.5, can remove optionality. All properties go into the `required` list, and `null` stands for missing data. The cost is that every nullable property uses one of the 16 union-type parameters that a request may have. Where properties stay optional, their place is after the required ones. These measures work around property ordering in structured outputs, under which a skipped property can't be revisited after a later one is written.